Referring to a page element, and not only to a pixel position, is possible when Claude works on a website through Claude Platform. The application runs a browser under its own control and reports back with page state or screenshots. Claude then clicks, types, or calls a page-aware member tool such as `form_input` or `get_page_text`. Form filling, reading content and multi-tab work are typical jobs for this arrangement, which is the browser use tool.